**Telling identifiers apart in a log**

A support engineer named Oluwaseun is reading saved API responses from a property-management firm's nightly job. Each record holds two long, random-looking strings, and he has been guessing which names the secret and which names its container.

The records come from Update Bundle Credential, a beta Claude API endpoint. It changes a Bundle credential, a secret that a Claude Tag Bundle holds for an outside service. Three fields of the returned object identify it:

```json
{
  "id": "apc_01SvpyRQK3nN6eH9uhRA7n1q",
  "bundle_id": "capp_011CZkZjLP1cWxj5EtMmdgbq",
  "type": "bundle_credential"
}
```

The `id` starts with `apc_` and names the credential itself. The `bundle_id` starts with `capp_` and names the Bundle. The `type` value, `"bundle_credential"`, labels the kind of object. An update doesn't alter the credential's identifier, so the `apc_` value in a response is the same one that the job placed in the request path.